**A permission rule is active, but I can't find it**

*Claude Code keeps allowing a command I approved ages ago. I searched `.claude/settings.local.json` at the repo root and the rule isn't there. Am I losing my mind?*

Probably not. Look for another `.claude/settings.local.json` in the directory you launched Claude Code from. Before v2.1.211, Claude Code saved the local settings file in that starting directory, and rules in such a leftover file can still be in effect.

With both files present, you may wonder which one wins. For most keys that hold a single value, `model` being one example, the value in the repository-root file applies when both files set it.